**Config says `claude-3-5-haiku-latest`. New value for Claude Haiku 5.5? We also have a Google Cloud deployment.**

Use `claude-haiku-5-5`. Your string is an alias of `claude-3-5-haiku-20241022`, the Claude Haiku 3.5 ID, and both get that same replacement. So does `claude-3-haiku-20240307`, the Claude Haiku 3 ID. On Claude Models on Google Cloud (Google managed), the old value is `claude-3-5-haiku@20241022`, and it also becomes `claude-haiku-5-5`. A Messages API request then looks like this:

```json
{
  "model": "claude-haiku-5-5",
  "max_tokens": 16000,
  "messages": [{ "role": "user", "content": "..." }]
}
```

For Amazon Bedrock, look up the Claude Haiku 5.5 ID for that platform. The ID is only one part of the migration, since items such as sampling parameters, tool versions, and stop reasons need attention too.